Reusing an older design system in Claude chats and in Claude Code depends on the plan. Free users can download the design systems they own, but their plan has no design systems in Claude. Paid users bring theirs over through the Artifacts page in Claude. An exception applies under the HIPAA-ready configuration, where design systems come across only once an Owner or Primary Owner selects "Move everything." These rules govern design systems created in standalone Claude Design, the version that closed on December 14, 2026.